The output memory store of a Claude Managed Agents dream is separate from the input memory store. A dream, the research preview job on the Claude API that reorganizes an agent's memory using past session transcripts, never modifies the store it was given as input. All results land in the output store instead, so a developer can review the reorganized memories and discard them if the result is unsatisfactory.